"Where does my code go?" is the response that an admin should expect first after announcing Claude Code to an engineering team. Having an answer to point to before the message is sent means that question can be handled right away. Either an internal page written by the company or the Data Usage page will serve. The pre-send checklist in the Claude Code communications kit calls this item the security/data-handling link.